**Dropping to one approver after a passing review**

A pull request that Claude's review passes can get by with one person instead of two, and Claude can add its own approval. The one person may be the author. This lighter requirement lasts only while `claude/code_review` reads `pass`, and files under `.claude/` are held at two by a separate rule. The Claude Approvals starter policy in `.claude/approvals.yml` achieves it with an `override` entry:

```yaml
verdict: { claude: comments, seats: 2 }
override:
  - { if: "claude/code_review = pass", verdict: { claude: approves, seats: 1 } }
```